# How to import memory into Claude

These steps are for Claude's new memory experience on the web or in Claude Desktop, on a Free, Pro, Max, Ultra, Team, or Enterprise plan.

**Before you begin.** Open Settings and check which version of memory you have. **Settings > Memory**, or a **Memory from chats** setting under **Settings > Your Claude** in the updated Settings layout, means that you have the new experience. **Memory** under **Settings > Capabilities**, or a **Generate memory from chat history** setting in the updated layout, means that you have the legacy experience, which has its own instructions.

Claude's built-in import flow takes three steps.

1. **Export from your current AI service.** Send that service the export prompt that Anthropic recommends, and copy the list of memories that it returns.
2. **Open the import flow.** In Claude, go to **Settings > Your Claude**, or to **Settings > Memory** if you have the older Settings layout, and select "Start import." The flow displays the recommended prompt together with a text box for the results.
3. **Paste and import.** Put the exported text in the box and click "Add to memory." Claude pulls out the key information and saves it as individual memory entries, which you can review in the memory panel.

Your updated memory shows up shortly after the import finishes. To hear what was picked up, click "See what Claude learned about you." That button opens a new conversation with the prompt "I updated my memory. What did you learn about me?"

Memory imports are experimental and under active development, and at this stage Claude may not always incorporate imported memories successfully.